**Q: What does ticking "Required" on a request header actually do? I assumed it was only a reminder on the form.**

It changes how the connection behaves. Each request header on a Claude custom connector (a remote MCP server added by URL) is either **Required** or optional, and the difference appears when the header has no stored value. If a required header has no value at connection time, the connection fails. If an optional header has no value, Claude leaves it out of the request. You make this choice for each header under **Request headers** in the **Add custom connector** dialog. Mark a header **Required** when the server can't work without it, such as one carrying its API key.